**Mixing request kinds in one `InputRequests` map**

`InputRequests`, the map of server-to-client requests in the Multi Round-Trip Requests (MRTR) pattern of Model Context Protocol (MCP) 2026-07-28, can hold several entries at once, and they may use different methods. Below, `github_login` is an elicitation and `capital_of_france` is a sampling request.

```json
{
  "github_login": {
    "method": "elicitation/create",
    "params": {
      "mode": "form",
      "message": "Please provide your GitHub username",
      "requestedSchema": {
        "type": "object",
        "properties": {
          "name": { "type": "string" }
        },
        "required": ["name"]
      }
    }
  },
  "capital_of_france": {
    "method": "sampling/createMessage",
    "params": {
      "messages": [
        {
          "role": "user",
          "content": {
            "type": "text",
            "text": "What is the capital of France?"
          }
        }
      ],
      "systemPrompt": "You are a helpful assistant.",
      "maxTokens": 100
    }
  }
}
```